**Product spec: a "show reasoning" switch for a chat built on message threads**

*Feature.* A homework-help chat uses Claude API message threads (the `thread` field) with adaptive thinking. Students get a switch that shows or hides Claude's reasoning in the middle of a conversation.

*Constraint.* Within a thread, `thinking` is fixed apart from `display` and `block_binding`. The switch therefore can't change the thinking `type`. It can change `display`, the field that sets which text thinking blocks hold.

*Behavior.*

```json
{"thinking": {"type": "adaptive", "display": "summarized"}}
```

The fragment above is the "show" position, and thinking blocks hold summary text. The one below is "hide", and the blocks are empty.

```json
{"thinking": {"type": "adaptive", "display": "omitted"}}
```

*Always send the value.* The default depends on the model, and the app runs on more than one.

- `"summarized"` is the default on Claude Opus 4.6, Sonnet 4.6, Opus 4.5 and Haiku 4.5. On these, hiding thinking text takes an explicit `"omitted"`. Opus 4.5 and Haiku 4.5 return a 400 error for `"adaptive"`, so the fragments above don't suit them.
- `"omitted"` is the default on Claude Haiku 5.5; Sonnet 5, 5.5 and 5.6; Opus 4.7, 4.8, 5, 5.5 and 5.6; Fable 5, 5.1 and 5.2; and Mythos Preview, 5, 5.1 and 5.2. On these, showing a summary takes an explicit `"summarized"`.

*Labeling.* The switch must not be described as a way to save money. `display` leaves what Claude generates and what is billed unchanged. When Claude skips thinking, there is no block to show in either position.